When a GitHub pull request is created with `gh pr create`, Claude Code links the session to that pull request automatically, a behaviour Anthropic introduced in release 2.1.27 of its agentic coding tool. To resume a session tied to a particular pull request, given its number or URL, the same release added the `--from-pr` flag.